**How to route bash tool calls inside an agent loop (Python)**

An application that offers Claude the bash tool (`bash_20250124`) through the Messages API must turn each of Claude's requests into a shell action. These steps cover that routing.

1. **Detect the request.** A response that uses the tool carries `stop_reason: "tool_use"`. Its `content` may open with a `text` block, so look through the blocks for those whose `type` is `tool_use` and whose `name` is `bash`.

2. **Inspect each block's `input`.** Claude sets one of two fields. `command` holds the bash command and is required unless Claude uses the optional `restart` field. Test for `restart` first, because such an input may contain no `command`.

```python
def handle_bash_input(tool_input, session):
    if tool_input.get("restart"):
        session.kill()
        session.start()
        return "Bash session restarted."
    return session.run(tool_input["command"])
```

Here `session` is the application's own wrapper around its bash process, and `kill`, `start` and `run` are methods that the developer writes. The restart branch ends the old shell, launches a new one and produces a confirmation for Claude.

3. **Capture both streams.** Write `run` so that it returns stdout and stderr together. That combined output is what goes back in the `tool_result` block, the block that reports the outcome of a tool call.

4. **Handle several calls at once.** With parallel tool use, one response can hold more than one bash `tool_use` block. Pass them to `handle_bash_input` one after another, in the order given, against the same `session`. Gather all of the results into a single `user` message.

5. **Send and repeat.** After receiving the results, Claude either requests another command in that session, which returns the loop to step 1, or answers with text.